A museum's audio-guide team has two Claude components: a visitor Q&A screen that calls the Messages API, and a research helper built on Managed Agents. The developer wonders whether each one needs a switch so that Claude reasons through hard art-history questions.

The feature involved is adaptive thinking, in which Claude decides per request whether to think and for how long. Its default depends on the API. In Managed Agents it is always on, so the research helper needs no setting. In the Messages API it is on by default, and where it is off by default, the request enables it with `thinking` set to `{"type": "adaptive"}`. That same request works whether a model thinks by default or only when asked. In Python:

```python
client = anthropic.Anthropic()

response = client.messages.create(
    model="claude-opus-5-6",
    max_tokens=16000,
    thinking={"type": "adaptive"},
    messages=[{"role": "user", "content": "Why did this painter change style late in life?"}],
)
```